**Where, what and who after a preserved-thinking break**

A developer sees that Claude Sonnet 5.5 lost a thinking block because earlier history changed, and wants the responsible function. The Claude API cannot supply it: `input_transformations`, the 400 error text and the diagnosis header all stop short of naming source lines. "Who wrote the edit" comes from scanning the application's code. "What changed" comes from comparing two consecutive request bodies, which `prefix_diff.py` does. "Where to look" comes from the `pattern` and `changed_validated` fields of `anthropic-thinking-prefix-mismatch`, an unpublished header to use when present and never depend on.